**How a custom collector routes Claude for M365 telemetry**

A custom OpenTelemetry collector takes over traces and logs in Claude for M365: while the add-in has the collector's settings loaded, they go only to that collector. Metrics still go to Anthropic. A collector set in the claude.ai admin console has two gaps. Until it has loaded, and after a read of it fails until a later read succeeds, traces and logs go to Anthropic through the allowlist filter, which removes every field that is not on an allowlist.